**MDM-only bootstrap keys in Claude Desktop**

`bootstrapEnabled`, `bootstrapUrl`, `bootstrapOidc` and `bootstrapHeaders` all carry the label "MDM only". The label means that each key can be set in just two places: a mobile device management (MDM) profile or the local configuration file. These keys tell Claude Desktop whether and how to reach a bootstrap server, the HTTPS endpoint an organization hosts to deliver per-user configuration. If that server includes any of the four in its JSON response, Claude Desktop ignores the value.